Why bother with the long employment-legal setup interview? Can't the plugin just work with defaults?

The cold-start-interview skill of the employment-legal plugin (anthropics/claude-for-legal) has a rationale ready for users who push back on the time cost. Every command in the plugin reads from the configuration that the interview writes, so a generic configuration gives generic output: a default jurisdiction table, a default list of high-risk termination flags, a default escalation matrix, and a review that treats California and Texas the same way. Supplying your actual footprint, your actual hiring and termination triggers and your actual reporting lines is, in the skill's words, the difference between "an employment AI tool" and "a tool that knows where your people are and what has bitten you before."